**No special setup is needed to have Claude draft an Agent Skill**

After finishing an analysis with Claude, a developer can simply say: "Create a Skill that captures this BigQuery analysis pattern we just used. Include the table schemas, naming conventions, and the rule about filtering test accounts." There is no need to prepare a dedicated system prompt or load a "writing skills" skill beforehand, since Claude models natively handle how Agent Skills are formatted and structured. The result is properly structured `SKILL.md` content with appropriate frontmatter and body.